A dependency audit at a language-exchange startup turns up an old microservice that suggests instant replies during video calls. It runs on Claude Opus 4.6 with a speed option that nobody has touched in months.

That option is fast mode, the research preview for significantly faster output token generation at premium pricing. Fast mode for Claude Opus 4.6 was deprecated on May 28, 2026, with removal set for approximately 30 days after launch. Two migration targets were named: fast mode for Claude Opus 4.8 or fast mode for Claude Opus 4.7. The Claude Opus 4.8 version was a research preview on the Claude API only. The Claude Opus 4.7 version used `model: "claude-opus-4-7"`, `speed: "fast"`, and the `fast-mode-2026-02-01` beta header, with the same pricing, rate limits, and waitlist access as the Claude Opus 4.6 version.